**Platform team says we're on `bedrock-mantle`. I'm new to this: what do I call in Go, and how does streaming arrive?**

Call `bedrock.NewMantleClient`. It belongs to the Anthropic Go SDK's Bedrock package and is the entry point for Amazon Bedrock's `bedrock-mantle` endpoint:

```go
import "github.com/anthropics/anthropic-sdk-go/v2/bedrock"
```

Streaming from this client happens over SSE (server-sent events).

You will see other functions in that package, namely `bedrock.WithLoadDefaultConfig(ctx)` and `bedrock.WithConfig(cfg)`. Those serve a different Bedrock endpoint, `bedrock-runtime`, and its `InvokeModel` API. What you use for Claude on Bedrock depends on the endpoint, and because your team named `bedrock-mantle`, `bedrock.NewMantleClient` is the match.